**Q: We kept the same effort value when switching from Opus 5.5 to Opus 5.6, and token usage per task shifted. How should we re-pick it?**

A shift is unsurprising, because an effort level doesn't produce the same amount of thinking on Claude Opus 5.6 as on Claude Opus 5.5. Effort, set with `output_config.effort` on the Claude API, is the main control over how much the model thinks, and a value tuned on the older model needs a fresh check.

Start from `medium`, the default. Run a set of your real tasks at several levels, and include `low` in the comparison. For each level, look at three things: the quality of the results, the tokens used, and the cost per task. Pick the level from those measurements.